A head of strategy reviews target profiles every week and worries that squeezing one to fit the page limit could drop the parts he relies on. He uses tear sheets, short company profiles, generated with the Corp Dev (Corporate Development) template of the S&P Global plugin's tear-sheet skill.

That template trims content when a profile exceeds 2 pages, but it protects three parts that are never cut for space. They are Business & Product Overview (section 2), the core table of the Financial Summary (section 5), and Integration Considerations (section 8). For section 5 the protection names the core table specifically; the prose under the Capital Structure sub-table is on the list of possible cuts. Space is found elsewhere, beginning with the Ownership Snapshot, which is omitted entirely.